`pandadoc-engagement-tracker` is the skill in the PandaDoc plugin for Claude that follows signing progress recipient by recipient across documents that are out. As the Claude marketplace listing describes it, the skill shows who has signed, who has not, the order of signing, and which documents have stalled. It can also remind or fix signers, and it does so on request.